**Every time my connector sends someone to our website, Claude asks them to confirm first. Can I get rid of that popup?**

Yes, for destinations you declare. The popup is the **Open external link** confirmation prompt. If your connector uses the `ui/open-link` capability to open URLs in the user's browser or native apps, provide a list of allowed link URIs with your Connectors Directory submission. These are the link targets your server will request, and Claude suppresses the prompt for them. Each entry must be owned by your organization.

The list is optional. Without it, users see the confirmation each time your connector opens a web link. It also doesn't block anything: links to web destinations that aren't on the list still work, but users must confirm before they open.